**How the Stripe plugin's listing describes itself**

The Stripe plugin's page in the Claude plugin marketplace opens with a four-sentence summary: "Accept payments and manage your business with Stripe. Build and debug integrations with help from the Docs. Set up hosting, domains, and databases. Incorporate your company with Stripe Atlas." The description therefore reaches beyond payment code to infrastructure setup and company incorporation.